"Do people actually take Claude Code's suggestions?" asks the head of engineering at a grocery delivery app. The developer building the dashboard sees counts in the data but no percentage.

The Claude Code Analytics API reports, under `tool_actions`, how many proposals a user accepted and rejected for four tools: Edit, MultiEdit, Write and NotebookEdit. The acceptance rate is computed per tool type as `accepted / (accepted + rejected)`. With 45 accepted and 5 rejected for `edit_tool`, that is 45 out of 50, or 90 percent.

```python
for tool, counts in record["tool_actions"].items():
    total = counts["accepted"] + counts["rejected"]
    if total:
        print(tool, counts["accepted"] / total)
```

This Python loop handles one record. A person may have several records per day, so a daily rate comes from summing their counts first and dividing afterward.